neimo. is k-ID's regulatory research assistant for children's digital safety. It is listed as a plugin in the Claude marketplace on claude.com, and its listing carries an "Add to Claude" link for adding it to Claude. The name is written in lowercase with a trailing period. Its subject is regulation, specifically questions about kids' privacy and age assurance.